# Design note: a consistent, traceable decision log with Claude Cowork

**Goal.** Entries that Claude Cowork writes from chat threads and email chains should support follow-up, lead back to the original conversation, and look the same regardless of who captures them.

**Choice 1: every next step has an owner and a date.** The prompt requires "who owns each next step with the date they committed to". Loose agreement in a thread gives nobody anything to chase, and this requirement turns it into accountable line items.

**Choice 2: every item carries a link.** Claude links each item to its origin, which is the thread permalink or the email chain stored in the working folder. A reader who questions a line is one click from the conversation behind it.

**Choice 3: the rules live in a custom skill.** One person tells Claude the team's own rules for the task, such as the entry format and the sign-off rules, and then asks Claude to save the work:

```
Make what we've done in this task so far into a skill called /decision-log.
```

That person reviews the resulting skill and saves it if Claude has not already done so.

**Choice 4: the skill is shared.** `/decision-log` carries three things: the entry format, the sign-off rules and the location of the log. Sharing it lets anyone on the team turn a thread into an entry by the same method, which keeps the running log consistent no matter who does the capturing.